Lifecycle rules, and not requests, are what clear object versions from `slab/` and `safeguards-data/slab/` in an Enterprise Frontier Safeguards (EFS) customer-held Amazon S3 bucket. The bucket policy refuses permanent version deletion in those two folders no matter which principal asks. That policy outlives the CloudFormation stack because it is retained on deletion. An owner who wants an empty bucket therefore has one edit to make first, which is to drop the statement `NobodyHardDeletesSlabVersions` from the policy.